Giving customers more tools for solving observability challenges was the aim of Grafana's plan to explore Model Context Protocol integrations further, as reported in Anthropic's case study on the Claude-powered Grafana Assistant. The company's outlook pairs people with agents: agents sift through relevant incidents and data to produce a cohesive map of the situation, and humans concentrate on delivering fixes. That view, along with the prediction that "AI will greatly shape the observability space," came from Maurice Rochau of Grafana Labs.